**Q: Claude miscounts objects in photos. Got a prompt that helps?**

The Claude Cookbook notebook "Best practices for using vision with Claude" (May 8, 2024), whose code calls `claude-opus-5-5`, shows one. Given a photo of 9 dogs and only "How many dogs are in this picture?", Claude said 10. With the same image and this text, it answered 9:

```
You have perfect vision and pay great attention to detail which makes you an expert at counting objects in images. How many dogs are in this picture? Before providing the answer in <answer> tags, think step by step in <thinking> tags and analyze every part of the image.
```

The prompt assigns an expert role and asks for reasoning before the answer. In its `<thinking>` tags, Claude scanned the photo from left to right, dog by dog.